**Q: I'm building my first MCP app and don't want to write the UI from a blank file. Does Anthropic publish any starter HTML for in-chat widgets?**

Yes. The `mcp-server-dev` plugin in the GitHub repository anthropics/claude-plugins-official includes a skill called `build-mcp-app`, which adds interactive UI widgets rendered inline in chat to an MCP server. That skill ships a reference file, `references/widget-templates.md`, with minimal HTML scaffolds for the common widget shapes. Among them are a single-select picker (a clickable list), a confirm dialog with Cancel and Confirm buttons, and a progress bar for long-running jobs. The file sums up its intended use as "Copy, fill in, ship": you take the scaffold closest to your need and fill in your own content.